Most of an advisor model's value arrives on the first call, while the approach is still open. Repeated calls are therefore unnecessary on a short task where the latest tool output already dictates the next move. A task running beyond a few steps is treated differently: one consult at minimum before the approach is chosen and one more before the work is declared done. This frequency guidance for a Claude Haiku 4.5 executor using the Claude API's advisor tool (beta) sits in Anthropic's alternative Haiku system prompt for predominantly coding or write-task workloads.